`claude-sonnet-4-20250514` and `claude-sonnet-5-6` show two different ID shapes on the Claude API. The first names Claude Sonnet 4 and ends in a date. The second names Claude Sonnet 5.6 and stops at the version number. The Claude Sonnet 5.6 ID is fixed, no date suffix is attached to it, and no separate alias exists alongside it.